An IT administrator keeps getting tickets about who has access to which Zoom video channel as staff join teams and change roles. He wants a small tool that can show, grant, change and remove that access.

The Zoom Video Management API handles this with channel permissions, and all four operations share one path. The Zoom plugin, a partner-built Claude plugin in Anthropic's knowledge-work-plugins repository, lists them in its reference file:

```
GET    /video_management/channels/{channelId}/permissions   # listChannelPermissions
POST   /video_management/channels/{channelId}/permissions   # createChannelPermissions
PATCH  /video_management/channels/{channelId}/permissions   # updateChannelPermissions
DELETE /video_management/channels/{channelId}/permissions   # DeleteChannelPermissions
```

GET lists a channel's permissions, POST creates them, PATCH updates them and DELETE deletes them. His tool can build the URL once from the channel's ID and vary only the HTTP method. These four calls make up the whole Permissions tag, and only `DeleteChannelPermissions` begins with a capital letter.